**Stored, yet nobody can use it**

A help-desk team confirms that its failed upload did store a new version of its ticket-triage plugin. Members still can't use the plugin's skills.

In the Claude Platform Plugins API, storing files and registering the version's skills with claude.ai are separate steps, and a failed upload can leave registration incomplete. No field shows this. The remedy is the procedure for `registration_pending`, the error that means the files were stored but registration didn't finish.

First rule out the version's content scan and the plugin's installation settings. For a plugin that is not pinned (pinning happens when someone chooses the served version), upload the same files again as a version, which reruns registration and stores another identical version. For a pinned plugin, upload a new version and then set `served_version_id` to it.